The founder of a small agency suspects that rewriting his main application may not be worth it, and he fears that any detailed plan will be tilted toward going ahead.

The feasibility prompt in Anthropic's Claude Code Migration Kit, `prompts/00-feasibility.md`, ends the report with one of three verdicts: migrate now, later, or don't. It states that "don't" is a valid outcome of a fully sketched plan.

The verdict comes with the single fact that would change it. That fact must be one the repository can't tell him, and the report explains how to check it in under a day. The report then closes with what Claude read and what it ran, so he can see the basis for the recommendation.